**Hooks in agent, skill and slash command frontmatter**

Frontmatter hooks arrived in Claude Code 2.1.0, released on January 7, 2026. Agent frontmatter could define PreToolUse, PostToolUse and Stop hooks scoped to the agent's lifecycle, and skill and slash command frontmatter gained hooks support too. The release also let plugins supply prompt and agent hook types, where only command hooks had been supported before, and added the `once: true` config for hooks.

```yaml
once: true
```